`BedrockMantleBackend.fromEnv()` supplies the backend that points Anthropic's Java SDK at Claude in Amazon Bedrock, the Messages API on the `bedrock-mantle` endpoint. The class is imported from `com.anthropic.bedrock.backends`, and its result goes to `.backend()` on the client builder. The Java SDK reads the environment only when this method is called, and the method uses the default AWS Region provider chain.

```java
import com.anthropic.bedrock.backends.BedrockMantleBackend;
import com.anthropic.client.AnthropicClient;
import com.anthropic.client.okhttp.AnthropicOkHttpClient;
import com.anthropic.models.messages.Message;
import com.anthropic.models.messages.MessageCreateParams;

void main() {
    AnthropicClient client = AnthropicOkHttpClient.builder()
        .backend(BedrockMantleBackend.fromEnv())
        .build();

    Message message = client.messages().create(
        MessageCreateParams.builder()
            .model("anthropic.claude-opus-5-5")
            .maxTokens(1024)
            .addUserMessage("Hello, Claude")
            .build()
    );
}
```

The request greets Claude Opus 5.5 with `maxTokens` at 1024.